**Q: If I want the cheapest Claude setup that passes my eval, shouldn't I start with the smallest model at low effort and work up?**

Start at the highest cost-plausible new-generation Claude tier at low effort instead. Cost-plausible means projected cost has not ruled the tier out. With tiers as rows (most capable on top) and effort as columns (low on the left), that is the top-left corner, the only entry that gives an unambiguous walk.

From there, a pass against your quality floor prunes the rest of the row, because higher effort costs more, and you step down a tier. A fail prunes the column below, because lower tiers at that effort are presumed to fail, and you step right. From the bottom-left corner, a fail leaves two uphill directions, stronger model or higher effort, with no way to choose without probing both.